**Which fields go in the request body when creating a Managed Agents memory store over raw HTTP?**

CreateMemoryStore takes three: `name`, `description` and `metadata`. Send them to `POST /v1/memory_stores`:

```http
POST /v1/memory_stores
anthropic-version: 2026-10-21
x-api-key: <key>
anthropic-beta: agent-memory-2026-07-22

{"name": "release-notes-agent", "description": "Style decisions from past releases"}
```

The result is a memory store, which in Claude Managed Agents is workspace-scoped memory that persists across sessions. Watch the beta header when you skip the SDK. Memory store endpoints use `agent-memory-2026-07-22` instead of the usual `managed-agents-2026-04-01`, and a request carrying both returns a 400. The API key can also be sent as `Authorization: Bearer <key>`.